On his first day with a startup's agent project, Darnell has an API key in the shell variable `ANTHROPIC_API_KEY`. Before writing any application code, he wants one terminal command that shows which environments are already set up.

A curl call to the Claude API's beta List Environments endpoint, `GET /v1/environments`, does the job:

```bash
curl https://api.anthropic.com/v1/environments \
    -H 'anthropic-version: 2026-10-21' \
    -H 'anthropic-beta: managed-agents-2026-04-01' \
    -H "Authorization: Bearer $ANTHROPIC_API_KEY"
```

Each header has a role. `anthropic-version` is set to `2026-10-21`. `anthropic-beta` carries the Managed Agents beta value, `managed-agents-2026-04-01`. The key travels as a bearer token in `Authorization`, and that header is wrapped in double quotes so the shell fills in the variable. With no query parameters, the call returns up to 20 environments and leaves out archived ones.